Support for mid-conversation system messages, which add system instructions after a conversation has begun, is restricted on Amazon Bedrock (`bedrock-runtime`) to select models called through the InvokeModel API. Claude Sonnet 5 is not among them. Developers on an unsupported model have two options: migrate to a model that supports the feature, or place the instructions in the top-level `system` field.